**Change request: retire the block on `uploads.example.com`**

**System:** Claude Tag API (beta, Claude Enterprise organizations only), Python SDK.

**Background.** A domain entry is a rule in a Claude Tag Bundle that allows or blocks Claude's requests to named hosts. Last quarter the team added a block entry for `uploads.example.com` with default matching, which covers every port, method and path.

**Reason for the change.** The team now wants Claude to use that service with a credential, and adding it returned `credential_host_restricted`. That error is returned when any of the organization's Bundles blocks the host on port 443. A single Bundle is enough, so the requester listed the entries of every Bundle and found this one block. The error concerns new credentials only. Credentials that already exist are governed by the order of precedence.

**Risk.** Removing the entry hands the decision to whatever is left: other domain entries, credentials, and the channel's environment (the sandbox Claude works in). If the environment's network access setting permits the host, requests that the block used to stop may start going through. The reviewer should read that setting before approving.

**Procedure.** Pass the entry's `apr_` ID first and the Bundle's `capp_` ID as `bundle_id`, using a key with `write:claude_tag`:

```python
import anthropic

client = anthropic.Anthropic()

deleted = client.beta.organization.claude_tag.bundles.domains.delete(
    "apr_01Tk7mWb4XcQ9dF2yLs8Vn3e",
    bundle_id="capp_011CZkZjLP1cWxj5EtMmdgbq",
)

print(deleted.bundle_domain_id)
```

The call works only if the entry isn't read-only, since the API can't update or delete read-only entries.

**Evidence of completion.** Attach the two-field confirmation to this request:

```json
{
  "type": "bundle_domain_deleted",
  "bundle_domain_id": "apr_01Tk7mWb4XcQ9dF2yLs8Vn3e"
}
```

The value of `bundle_domain_id` should equal the ID that was sent.